**Experienced with these tunnels, but first time deploying an extra install. Claude Enterprise, existing MCP tunnel, new Docker Compose stack. When do I stop retesting?**

Stop when the new install's own `mcp-proxy` log contains `request completed` with status `200` or `202`. A passing line in an older install's log doesn't meet that requirement, and neither does the member reporting that the tool answered. Each round is the usual test: a signed-in member asks Claude to use one of the connector's tools, and within 2 minutes you check the new stack's log:

```bash
docker compose logs --since 2m mcp-proxy | grep "request completed"
```

Look for the connector's hostname in `request_host`. Repeat the round until this install shows the passing line.